**We want to change the auto-delete setting on Zoom Phone recordings, update their status, and sometimes remove them outright. How many scopes is that?**

Two scope names cover those three endpoints. The granular OAuth scopes reference in the Zoom plugin for Claude (anthropics/knowledge-work-plugins) assigns `phone:update:call_recording` to both "Update Auto Delete Field" and "Update Recording Status". Removing a recording through "Delete a call recording" uses `phone:delete:call_recording`. Although the auto-delete endpoint has "delete" in its name, it falls under the `update` verb. Both scopes are listed in three forms: with no suffix, with `:admin` and with `:master`, giving for example `phone:update:call_recording:admin` and `phone:delete:call_recording:master`.